The Google Drive integration in Claude gives Claude access to documents stored in Drive. Once it is toggled on, Claude can read a file such as a resume directly from Google Drive, which means the user does not need to upload a PDF copy. Claude Academy's career planning use case lists this integration as the required context, since Claude needs the resume in order to compare it with target job postings.